**Widening or abandoning a search for an invoice or bill match in TRES**

When none of the listed candidates fits a ledger transaction, a user can type `more` and supply a contact name, a date or an amount. Claude then searches again with those hints or with looser windows and presents a new numbered list. Replying "none of these" stops the flow, and Claude says "OK, no match made. Tell me when you have more info." Replying with a number records the sub-transaction, the invoice or bill and its type as `(subTxId, invoiceOrBillId, entityType)`. These three responses make up Step 4 of `tres-invoice-bill-matching`, a skill in the TRES Finance plugin for Claude Code.